**I append each compaction summary to the end of my history. The Claude API keeps rejecting it. What shape does it want?**

On-demand compaction (beta `compact-2026-09-04`) expects the `compaction` block, which holds Claude's summary, to replace the summarized messages and come first in `messages`. Appending breaks that, and these 400 errors relate to the shape of the list:

- `compaction_block_misplaced`: summarized messages still sit ahead of the block. Remove them so the block leads.
- A 400 for multiple blocks: the request holds more than one `compaction` block. Keep exactly one, the newest.
- `compaction_nothing_to_summarize`: `messages` contains no `user` or `assistant` content, as with an empty list. Include at least one such message.

Compacting again summarizes the old summary along with everything after it, so older blocks can be discarded.